Counting the caveats on each Bedrock offering gives one for Amazon Bedrock and two for Amazon Bedrock (bedrock-runtime) when the goal is to resume a paused Claude turn with a token. The caveat they have in common is that AWS GovCloud doesn't get the feature. The extra one, attached to bedrock-runtime, says to call through InvokeModel and rules out Converse. Both concern Resumable Messages, which are in beta on the Messages API.